**Questions and answers: Claude Managed Agents sessions and workspaces**

*How do I record which workspace a session belongs to?*
A workspace is a subdivision of your organization that separates API usage and resources. Read the `anthropic-workspace-id` header from the response that creates the session, and store it with your own record of that session. The raw-response header accessors that the SDK offers for Messages API calls also read this header from other Claude API endpoints, and the Claude Managed Agents APIs are among them.

*What does the stored ID tell me about billing?*
It identifies the workspace whose usage, cost and rate limits the request counted toward. Compare it with the `workspace_id` field in rows from the Usage and Cost Analytics API. The comparison holds for the default workspace as well, because those rows use the ID that the header reports.

*I have only the ID. How do I find the session in the Claude Console?*
Open the Workspaces page at `platform.claude.com/settings/workspaces` and find the name that goes with the ID. Choose that name in the workspace picker on a page such as Files. The same two steps locate a request's other resources, such as files, message batches and skills.

*My sessions run in the default workspace. Will its spend limit stop them?*
Possibly not. A spend limit on the default workspace might neither count nor stop usage from Claude Managed Agents sessions. The same warning covers Claude Console usage such as playground, and Claude Code or Claude Desktop usage by a member who signs in with a Claude Console account and uses the default workspace. The organization's spend limit does apply to all of it.